Support engineer Aaliyah is reviewing a session from a bike-rental company's agent in which the model had no overview of its skills, although the skill folder was supplied. She wants to know how that can happen.

Claude Managed Agents on Amazon Bedrock builds a list of sandbox skills, the skills in a folder for the session's sandbox, and the model gets it only if the session's agent has the `bash` tool enabled. Even so, the list can be missing in two cases. One is a sandbox that is slow to start. The other is when the session agent's `bash` settings change to allow the list only after the session's first model request.

Without the list, the model gets only the folder's path and must find the skills itself. To avoid the second case, Aaliyah has `bash` enabled before the session's first model request.